"If we swap models next sprint, do our latency charts go blank?" asks the product lead of a flashcard-generating study app. The developer is about to replace `claude-sonnet-4-6` with `claude-opus-5-6`, and the charts are built from per-request records sent by the Python client.

Those records are spans from OpenTelemetry tracing in the Anthropic SDK, and SDK tracing is available on every model. A call like this one is traced whichever Claude model it names:

```python
client = Anthropic()

message = client.messages.create(
    model="claude-opus-5-6",
    max_tokens=1024,
    messages=[{"role": "user", "content": "Make five cards on cell division"}],
)
```

The thing to check is the platform. All seven supported platforms list the Messages API, so this app is covered on any of them. If the team later adopts Managed Agents, only the Claude API, Claude Platform on AWS, and Claude Models on Google Cloud (Anthropic managed) list SDK tracing for it.